Whether Claude merged the right duplicates and surfaced useful insights can be judged from a run on just a few transcripts, by reviewing the output store in the Claude Console or with the Memory Stores API. A modest run also costs less, because additional or lengthier input sessions raise the bill. For that reason the advice for dreams, the research preview memory-curation jobs in Claude Managed Agents, is to start on a small batch of sessions and scale up after the curation proves good enough.